**A token budget that keeps coming up short**

A multi-step Claude API agent uses thinking and prompt caching, and its planned token budget covers the system prompt, the user's request and each tool's output. Reported input runs higher than the plan. The gap can come from reasoning that Claude generated on previous turns, which the agent sends back and the cache then serves. Usage metrics treat that content as input, so cost calculations need a line for cached thinking blocks, which count as input tokens whenever they are read from the cache.